**Q: Which OS account should own the shell for Claude's bash tool? Root would save me a lot of permission headaches.**

Use the least-privileged user that can still get the job done. The bash tool (`bash_20250124`) on the Claude API is a client tool: Claude only names a command in a `tool_use` block, and your application executes whatever was named. Every one of those commands has to be handled as untrusted input, so the account running them should hold no more rights than the work needs. The account is only half of the setup. The session itself belongs in an isolated environment, a container or a virtual machine for example, and the restricted user runs inside that environment.